**Q: As far as I know, `model` is always just a string. So where am I supposed to set effort when I create a Managed Agents agent?**

`model` isn't limited to a string on this endpoint. In a Create Agent request (`POST /v1/agents`, in the Claude API's Managed Agents beta), the field accepts either a plain model string such as `claude-opus-5-5` or a configuration object. The object form lets you choose the model along with its effort and speed:

```json
"model": {
  "id": "claude-opus-5-5",
  "effort": "high",
  "speed": "standard"
}
```

The model identifier moves into `id`, while `effort` and `speed` sit beside it in the same object. Either form of the request must send `anthropic-beta: managed-agents-2026-04-01`, since the endpoint is in beta.